To pick an authentication method for Claude Platform on AWS, check where the AWS credentials live. When the process calling the Claude API holds them itself, SigV4 authentication (signing requests with AWS Signature Version 4) is usually simpler, since being able to mint a token locally means SigV4 credentials are already present. When one process holds the credentials and a different one makes the calls, use a short-term API key, a time-limited token generated from those credentials.